Random stratified splitting is the required way to divide an eval's cases into train and test when the eval will be hillclimbed, meaning used for repeated rounds of improving a Claude API prompt or configuration. Cases are drawn at random, stratified by `tags[0]`, the first entry in each case's tags. The aim is for train and test to represent the same population. Baseline score must never decide which side of the split a case lands on.